**Why would a threat model list a likelihood as "unknown"? I saw that in the Cookbook vulnerability agent's output and wondered if it had failed.**

The rating was deliberate. In the sample run of the Claude Cookbook vulnerability detection agent (April 22, 2026, Claude Agent SDK with `claude-opus-4-7`), the bootstrap draft was a threat model written from the test file `canary.c` alone, before any application owner had weighed in. Threat T6 covered path handling of `argv[1]`: the program has no canonicalization or allow-list, so it opens any readable path, including symlinks and device nodes.

How much that matters depends on the privilege of whoever invokes the binary, and the code cannot reveal that. The draft therefore rated T6's likelihood as unknown and gave invoker privilege as the reason.